**Q: Copying agent IDs by hand between two `ant` commands is getting old. What's the pattern for passing one command's result to the next?**

Store the ID in a shell variable through command substitution, then hand the variable to the follow-up command. With the `ant` CLI and Claude Managed Agents, it looks like this:

```bash
FIRST_AGENT=$(ant beta:agents list --transform id --raw-output | head -1)

ant beta:agents:versions list --agent-id "$FIRST_AGENT" --format jsonl
```

The first line works because `--transform id --raw-output` makes a list endpoint emit one unquoted ID per line, and `head -1` keeps only the first result. The second line passes that captured value to `--agent-id`, which lists the versions of that agent in the `jsonl` format.